`runc` is a fallback runtime for sandboxes in self-hosted Claude Managed Agents on Kubernetes. It is the standard container runtime, meant for nodes that can run neither gVisor nor Kata. Those two are sandboxed runtimes, and Anthropic recommends using one of them. Choosing `runc` gives up isolation, since the commands that agents run share the kernel of the node. If that kernel has a flaw, an agent can use it to take control of the node together with every pod on it.